**If code can verify the output, let it**

For each quality an eval measures in a Claude application's outputs, the first question is whether code can decide pass or fail. A yes settles the grading method, even if asking a language model to judge would be more convenient to set up. Model judges are open to gaming and may be swayed by surface features, which is why the preferred grader, whenever one is available, is the programmatic check.